The Guidepoint plugin, according to its listing in the Claude marketplace, lets Claude pull verbatim excerpts from 100,000+ expert interview transcripts, which the listing describes as compliance-reviewed. Verbatim means that the excerpts reproduce the transcript's own wording. Every transcript that an excerpt is taken from is linked inline, and Guidepoint gives the purpose of those links as "verifiable, trusted data."